**A tweet that sounds positive but is not**

"Yeah, sure, that was the best movie I've seen since 'Plan 9 from Outer Space'" reads at first like a compliment. The film it names is famous for being terrible, which makes the tweet a negative review. When Claude is asked to label tweets "Positive" or "Negative", a case like this might be misclassified. The remedy is to put sample input/output pairs in the prompt, such as a straightforward tweet marked "Positive" and a mocking one marked "Negative". The pitfall that these examples address is sarcasm.